A marketing manager is about to give twelve non-technical colleagues an AI workspace and is unsure what to do in the first week. Should the uses be chosen for them? Elli Rader, Chief Revenue Officer of the AI-native engineering firm Blank Metal, was asked in a Claude customer Q&A for the one thing to tell another team getting started with Claude Cowork, the product that gives Claude access to local files and lets it complete tasks autonomously. Rader's answer: "Start with the Cowork training." The next step Rader advised is to give teams the opportunity and support to build their own things. Rader's reasoning is that this unlocks a great deal of their creativity, which ultimately drives better use cases. Blank Metal has trained more than 700 people in Claude Code and Cowork.